**Q: Quality Register unreachable during a Claude for Manufacturing run. What happens to the start date in the banner?**

The start date is never dropped. Normally the banner on the Quality Register, the plugin's dashboard of NCRs (nonconformance write-ups), reads "Tracks NCRs run through this plugin since [date of the oldest record]. Not your full quality library." A fallback run delivers the page in the conversation instead of updating the dashboard, and when it has no register to read the oldest record from, the live-dashboard rules have the banner say:

> *since [date unknown: the register was not reachable this run]*

The sentence keeps its shape, so a reader always sees that a start date exists and either what it is or why it is missing.